**Q: any way to see what a dynamic workflow is doing while it runs in the Claude Code terminal?**

Yes. In the Claude Code CLI, the `/workflows` command lets you watch runs interactively:

```
/workflows
```

A dynamic workflow is a JavaScript orchestration script that Claude writes for a task, and the Workflow tool's runtime executes it in the background, spawning subagents in parallel or in stages. The `/workflows` command is how you follow that background activity from the CLI. If a run turns out to be worth keeping, the CLI also lets you save the workflow with a keystroke.